**Q: I went looking for a half-life estimate in the binder-gauntlet back-tests and found none. Why leave out something so important?**

The omission is deliberate. The back-tests page of binder-gauntlet, Anthropic's skill for designing and checking de novo miniprotein binders, says that pharmacokinetics at this size is set by format, not sequence. An unmodified protein this small is filtered by the kidney within hours. Half-life comes from what the binder is attached to: an Fc, an albumin binder or a polymer. Since the sequence does not set the outcome, the page predicts no pharmacokinetic property and lists anything pharmacokinetic among the things it did not compute.